**The risk of a user-writable SSH program**

Someone who can swap out the `ssh` program that Claude Desktop on 3P runs gains two things: a view of SSH passwords, and a way past the administrator's controls. The controls that can be bypassed are the choice of client program and `sshHostAllowlist`, which lists the hosts where SSH sessions are turned on. Administrators address this by picking a path where users have no write access and setting it as the value of `sshClientPath`.